**Suppose a Claude Tag session is still sitting on one of our self-hosted runners with commits that were never pushed, and the retention period deletes it. Do the commits survive?**

They may not. If a runner still holds the session when **Retention period for Claude Tag sessions** (an Enterprise plan setting) deletes it, the runner stops that session. It then does what it does at the end of any session: it normally removes any local branch or working tree that it set up for that session alone.

Work that was never pushed can be lost at that point. The safeguard is your `post-session` hook, so if unpushed work matters to you, have that hook save it.